Someone who has only ever run Kubernetes inherits a farm equipment dealer's parts-lookup tools on a plain Linux host. His instinct after a certificate change is to restart everything, since that's what he did in the cluster.

With a Claude Enterprise MCP tunnel, the way to start serving the certificate from a certificate authority (CA) that setup added depends on the deployment tool. Both begin with an `openssl verify` check that must print `OK`.

- **Helm:** once verification passes, run `kubectl -n mcp-tunnel rollout restart deployment/mcp-tunnel`.
- **Docker Compose:** watch the `mcp-proxy` log for `TLS certificate reloaded` with a time after setup ran. Create the proxy and tunnel client containers again only if that line is missing after 2 minutes.

On his host, then, the first move is to read the log. For research preview tunnels, this holds on release 3.0.0 or later.